"Step one: shut down the new version," reads the draft rollback plan at a stock-photo agency, whose captioning agents gained several settings after the last upgrade.

That order is wrong for some settings in self-hosted Claude Managed Agents. A few, such as TLS for the egress gateway, have to be undone while the new release still runs.

Before stopping anything, list the settings added since the upgrade and look up each one's rollback steps in the documentation inside the new release's archive. Check that archive's `CHANGELOG.md` for extra work to go back from each release, and add it to the two steps that a redeploy and a backup restore share: preparing the old release's files and turning off idle cleanup. Keep a record of everything that gets undone.